**I just got my first ramp limit error from the Claude API. Where can I learn how much I'm allowed to grow per minute?**

Read the error message. It usually states three numbers: your current ramp limit, the step, and your organization's rate limit. The ramp limit is the cap on how fast your token usage on a model can grow, and the step is how far above your recent per-minute peak you can go each minute.

Treat those numbers as specific to that model and that moment. Both the step and the starting amount, which is the lowest the ramp limit ever goes, vary by model and can change. A step you noted for one Claude model may not hold for another model, or for the same model later.